**`worktree has commits that are not pushed anywhere` in Claude Code**

This text appeared on the `kept` line of `claude rm` output in Claude Code versions before v2.1.268. Those versions placed the summary of a background session's unpushed commits directly on the `kept` line, and printed this phrase in place of the summary when they couldn't summarize the commits. From v2.1.268 the summary sits on a separate detail line, whose fallback text is `The worktree has unpushed commits`.